A developer at a food-delivery startup pastes a new `gateway:` block at the bottom of `values.yaml` to adjust one setting. The deployment tool prints no warning, yet the settings in the earlier `gateway:` block are gone.

The file configures the Helm chart for the MCP tunnel stack in Claude Enterprise, which connects Claude to MCP servers on a private network. When a key is repeated in `values.yaml`, Helm keeps only its last block and gives no warning. The pasted block therefore displaced the original one.

To repair it, the developer moves the new setting under the existing `gateway` key, deletes the duplicate, and applies the change. No key should appear twice.

For a view of everything the chart lets them set, the developer runs `helm show values` with the chart address used to install the chart. That command prints all the chart's values.